**Q: The support-desk plan spotted holes in the diagnostics eval. Those got filled before the change was kept, didn't they?**

No. The as-tool run of the support-desk example in anthropics/single-agent-loop-kit, dated 2026-10-09, identified two gap tasks, meaning eval tasks that were missing for the `diagnostics` subagent. One has the customer give the serial number on a second turn. The other uses a serial number that does not exist, so the tool errors. By agreement with the person directing the run, neither was added to the eval, `evals/golden.jsonl`. When the person decided to keep the change that calls `diagnostics` as a tool, the plan still listed both tasks as missing from the eval and left them open.